**Q: Which charts do I get in Claude Code analytics once GitHub is connected?**

With contribution metrics enabled (a public beta on Claude for Teams and Claude for Enterprise plans), the Claude Code analytics dashboard at claude.ai/analytics/claude-code includes three charts:

* **Total PRs per user** divides the pull requests (PRs) merged per day by daily active users.
* **PRs with Claude Code** compares each day's merged PRs with Claude Code to **All PRs**.
* **Leaderboard** lists the top 10 users by **All PRs** count and shows the percentage of each user's PRs made with Claude Code.

A merged PR counts as "with Claude Code" when it contains at least one line written with Claude Code. The leaderboard ranks by all PRs, not by Claude Code PRs alone.